A developer on a finance-systems team is asked to notify procurement when the purchase order on the company's Claude account changes, and to notify the tax accountant when tax numbers change. His first version forwards every billing change to both people, who have started ignoring the messages.

The `billing_detail_updated` activity in the Claude API's compliance activity feed (`GET /v1/compliance/activities`) has a property called `field` that names which billing detail changed. It takes one of eight values: `billing_address`, `currency`, `invoice_emails`, `legal_name`, `payment_terms`, `purchase_order`, `tax_ids` or `unspecified`. Routing on it in Python takes a small table, with a fallback that also catches `unspecified`:

```python
routes = {"purchase_order": "procurement", "tax_ids": "tax"}
team = routes.get(activity["field"], "finance")
```

His notification can say which detail changed but can't quote the new purchase order number, because the activity leaves the value out.